A link can point to a single event within a Claude Managed Agents (beta) session, so that the person who follows it does not have to search the transcript for it. Such a link is the session's Claude Console URL with the event's ID added as a query string. The session viewer then opens at that event. The suffix has the form `?event={event_id}`.